# Interview questions on Claude's manual extended thinking, with model answers

**Which Claude models offer nothing but manual extended thinking?**
There are three: Claude Haiku 4.5 (`claude-haiku-4-5-20251001`), Claude Opus 4.5 (`claude-opus-4-5-20251101`) and Claude Sonnet 4.5. All of them have thinking off by default and think only when the Messages API request sets `thinking`.

**Are all three still generally available?**
Not equally. Claude Opus 4.5 is deprecated on Anthropic-operated platforms. Claude Sonnet 4.5 is retired, except on Amazon Bedrock (`bedrock-runtime`).

**Write a request that makes Claude Haiku 4.5 think.**

```python
import anthropic

response = anthropic.Anthropic().messages.create(
    model="claude-haiku-4-5-20251001",
    max_tokens=12000,
    thinking={"type": "enabled", "budget_tokens": 6000},
    messages=[{"role": "user", "content": "Schedule five shifts across three nurses fairly."}],
)
```

**Why is 6000 lower than 12000 in that Python call?**
`budget_tokens` has to be less than `max_tokens` so that the response itself has room. Interleaved thinking is the exception to that requirement.

**Will Claude stop thinking at exactly 6000 tokens?**
The value doesn't promise that. It sets a target for the number of tokens Claude uses for thinking and is not a strict cap.

**The call sets no `display`. What do the `thinking` blocks contain?**
They hold a summary of the thinking. `display` sets what each `thinking` block returns, and on Claude 4.6 and earlier models, Haiku 4.5 included, it defaults to `"summarized"`. The other value, `"omitted"`, leaves the block's `thinking` field empty. The field can be set with `type: "enabled"` as well as with `type: "adaptive"`.

**Can the length of that summary be compared with the budget?**
That comparison measures the wrong thing. The budget applies to Claude's full thinking, not to the summary returned in the response.